**Trying one runner before the whole fleet**

One test runner that passes its `/healthz` check is the checkpoint before you stop a fleet of Claude Code self-hosted runners. Select it with a tag, account, or pod selector that is its alone, put the rule in place ahead of its start, and supply the Agent Proxy's address and hosts entry. Skip this if existing runners must register directly. Earlier come the updates: every copy of an already running proxy, followed by the runners' Claude Code. For testing ahead of time, a separate test environment has its own key and proxy. These steps precede the switch to the egress rule of the public beta Agent Proxy.